An on-call engineer is paged because a Linux service that joins Zoom meetings has started getting rejected. The logs show status 401 and complaints about a bad signature, and she needs to know where to look first.

The fast decision tree in the Zoom plugin's Meeting SDK Linux preflight runbook, part of Anthropic's `knowledge-work-plugins` GitHub repository, has a line for this symptom: "401/signature errors -> backend signature claims/time skew/app credentials mismatch."

That gives her three suspects. One is the claims, the fields inside the Meeting SDK signature or JWT, which the runbook says the backend generates. Another is time skew, a clock that is off. The third is a mismatch in the app credentials, the Meeting SDK app's Client ID and Secret. The runbook is meant for use before deep debugging, so she checks these three before tracing the client code.